Among the fields of the Claude Managed Agents `session.usage` event, `active_seconds` is the one that runtime cost is priced on. It handles concurrency by counting overlap a single time: a stretch during which several threads run at once adds its length once, not once per thread. Use this session-level figure when reasoning about what a session's runtime costs.